Turning effort down and delegating to a cheaper model are two ways to spend less than Claude Fable 5.2 alone at `high`. On Anthropic's internal defect-search benchmark (Claude Managed Agents, runs made before that model's release), staying solo at `low` kept mean F1 at 0.866 for $357 USD per run. Delegation went further on price, to $165 USD or 71% below solo `high`, but scored 0.833, which is 7.5 points under solo `high` and lower than every solo effort level. That delegated setup was a Claude Fable 5.2 orchestrator with Claude Sonnet 5.5 subagents.